An empty string acts as a delete instruction in a Claude Platform user profile update, but the rule belongs to `metadata`. Sending `{"trial_cohort": ""}` there removes the `trial_cohort` key, while keys missing from the request survive and keys sent with other values are overwritten. There is no way to blank out a value in the profile's end customer details: trying it with `null` fails with a `400`. The field under that limit is `external_user_details`.